**Q: I'm fairly new to Claude Code skills. Is there a way to say "while this skill is running, keep away from these tools"? And how long would that last?**

Put those tools in the skill's `disallowed-tools` frontmatter field, which blocks them while the skill is active. Its reach depends on how the skill runs:

- **Without `context: fork`**, the restriction covers calls Claude makes after you or Claude invoke the skill, for the rest of that turn.
- **With `context: fork`**, where the skill runs as a forked subagent, it covers that subagent's calls.

For a block that holds across all skills and prompts, add deny rules in your permission settings instead.